`Channel only` and `Full access`, the two permissive values of Claude Tag's `How should Claude work in channels with guests` setting, both make Claude Tag answer in Slack Connect channels (channels shared with another company), and both limit its access there. It has no memory, skills, repositories or workspace search in those channels. It also inherits nothing from the workspace or the organization, with one exception: an access bundle attached specifically for Slack Connect channels.